**Q: A repo in our Claude Tag Bundle was renamed on GitHub. I assumed the API always rejects old names. Is that right?**

Not always. In the Claude Tag API (beta, Claude Enterprise organizations only), Update Bundle Repositories normally refuses a former name. If another repository or GitHub organization has taken that name and you're allowed to add it, the name is accepted in five cases:

1. You also send the renamed repository's current name.
2. The list holding the repository changed after the rename, so the Bundle stores the new name.
3. The repository was renamed twice with no update to its stored name in between, and you send the middle name.
4. The repository was deleted or transferred.
5. The entry is `owner/*`, and another connected GitHub organization took the name.